A code review in which Claude can read and write memory files takes a single helper call in the Claude Cookbook notebook on memory and context management. The system prompt is just "You are a code reviewer.", `max_tokens` is 2048, `max_turns` is 5, and verbose output is on. Memory is connected through the `memory_handler` argument, which receives the notebook's `MemoryToolHandler` object. The Python function that accepts all of this is `run_conversation_loop()` from `memory_demo.demo_helpers`.

```python
from memory_demo.demo_helpers import run_conversation_loop

response = run_conversation_loop(
    client=client,
    model=MODEL,
    messages=messages,
    memory_handler=memory,
    system="You are a code reviewer.",
    max_tokens=2048,
    max_turns=5,
    verbose=True,
)
```